**Q: My workbook has several tabs. Which one will the TRES contacts import read, and do blank rows at the bottom cause trouble?**

With a multi-sheet XLSX workbook, the tres-import-contacts skill in the TRES Finance plugin for Claude Code looks for a sheet named "Contacts", ignoring case. When no sheet has that name, it uses the first sheet in the workbook. Blank rows at the bottom are filtered out. The skill reads XLSX files with the Python library openpyxl, which sometimes returns extra `None` rows at the end of a sheet, so any row whose cells are all `None` or empty strings is skipped.